**Bash keeps state, text editor changes files**

The bash tool (`bash`) gives Claude a persistent session for shell commands, and that session maintains state. The text editor tool (`text_editor`) lets Claude view and modify text files in order to debug, fix, and improve code. Both are Anthropic-schema client tools in the Claude API. Claude is trained on schemas that Anthropic publishes, but each `tool_use` block is executed by your application, which then sends the `tool_result`.